**The 1-hour prompt cache TTL and keep-alives on the Claude API**

The 1-hour TTL (time to live) is the prompt caching option for traffic with gaps of more than five minutes between calls. A keep-alive is the alternative for the same situation. The longer TTL has a clear limit: calls spaced hours apart fall outside its reach, so selecting it does nothing for that traffic pattern.